**Markdown in, Markdown out: two routines in the document-critique template compared**

The document-critique template belongs to the playground plugin in Anthropic's claude-plugins-official repository. Its example uses are reviews of SKILL.md files, READMEs, specs, proposals and code comments. Its layout places the line-numbered, highlighted document at left, a filterable suggestions panel with Approve, Reject and Comment at right, and the prompt output with a Copy Prompt button at the bottom. The left and bottom areas treat Markdown in opposite directions.

**The document panel turns Markdown-style text into HTML.** Working line by line, it skips fence lines of three backticks, using them to toggle `inCodeBlock` and to open or close a `code-block-wrapper` div. Lines starting with "# " and "## " become `h1` and `h2`. Inline formatting applies outside code blocks only:

```javascript
renderedLine = renderedLine.replace(/`([^`]+)`/g, '<code>$1</code>');
renderedLine = renderedLine.replace(/\*\*([^*]+)\*\*/g, '<strong>$1</strong>');
```

**The prompt output writes Markdown from decisions.** The `updatePrompt()` function collects approved suggestions and suggestions with comments. If both lists are empty, it shows a placeholder and returns. Otherwise it assembles text:

```javascript
let prompt = 'Please update [DOCUMENT] with the following changes:\n\n';

if (approved.length > 0) {
  prompt += '## Approved Improvements\n\n';
  for (const s of approved) {
    prompt += `**${s.lineRef}:** ${s.suggestion}`;
    if (s.userComment?.trim()) {
      prompt += `\n  → User note: ${s.userComment.trim()}`;
    }
    prompt += '\n\n';
  }
}
```

Each approved item appears as its line reference in bold followed by the suggestion text, and a trimmed "→ User note:" line is added when the reviewer left a comment. The first routine takes the document's lines as input, while the second reads the suggestions' statuses and comments.